**Q: We run Claude on Google Cloud's Agent Platform. Is there a Claude API call that shows which encryption keys and buckets our project has, region by region?**

There is: Get Google-Managed Project Data Controls. This Claude API endpoint gets a Google Cloud project's encryption keys and storage buckets for Claude on Google Cloud's Agent Platform, and it includes each region's status.

```
GET /v1/organizations/providers/google/projects/{project_number}/data_controls
```

The project is identified in the path by its project number, which replaces `{project_number}`. A single `GET` to the `data_controls` path covers the project's keys, its buckets and the status for each region.